# How to Get an MCP Governance Document Changed

These steps apply to governance content in the Model Context Protocol (MCP) project, which the Governance Working Group (WG) stewards.

1. **Check that the page is in the group's care.** The WG stewards content under `docs/community/` that covers governance, contributor-ladder, sep-guidelines, working-interest-groups, communication, antitrust, and project policies.

2. **Check who owns the page.** Some pages have an owner assigned outside the Governance WG, and the charter pages of Working Groups and Interest Groups are gated to Core Maintainers by CODEOWNERS. For both kinds, the WG collaborates with the owner and proposes changes, but it does not land them.

3. **Classify the change.** An editorial revision, such as a typo, clarification, or link fix, lands autonomously. A substantive revision begins with WG consensus and then follows the route that the group's charter assigns under Authority & Decision Rights.

4. **Plan for Core Maintainer approval where it is required.** Material governance changes need it, as do structural changes to the contributor ladder and revisions to Code of Conduct content.

5. **Use the Code of Conduct route for Code of Conduct text.** The WG drafts, revises, and maintains that text along with the adjacent reporting and escalation documentation. A content revision needs WG consensus first and Core Maintainer approval second.

6. **Take protocol changes elsewhere.** If your edit actually changes the MCP protocol, it belongs in the SEP process, which is the project's route for protocol changes, and with the relevant spec-producing Working Group. The Governance WG never owns sections of the specification. It may sponsor a SEP when that SEP changes a governance process.